**Questions and answers on the clearing edits in Claude API context editing**

Context editing, enabled with the beta flag `context-management-2025-06-27`, prunes stale content from an agent's conversation. These questions cover what its `clear_tool_uses` and `clear_thinking` edits remove.

**If an old tool result is cleared, does the model lose track of having called the tool?**
No. When `clear_tool_uses` removes an older result, a brief placeholder takes its place, and that placeholder tells the model the call happened.

**Can the arguments of the call be removed too?**
Yes. `clear_tool_uses` has an option named `clear_tool_inputs`. With it set, the call's input parameters are dropped in addition to its result.

**What does `clear_thinking` act on?**
It deletes thinking blocks, the model's intermediate reasoning, from prior turns of the conversation.

**My agent fetched a huge historical ledger for one claim and has moved on to others. Which edit helps?**
Tool clearing does. The ledger entered the conversation as a tool result, so `clear_tool_uses` is the edit that matches it. Clearing thinking blocks would leave the ledger where it is.

**Is there a cost to clearing?**
Each clear invalidates the prompt cache from the edited point forward. For `clear_tool_uses`, which fires when the conversation crosses a token threshold that you choose, the remedy is a threshold high enough that clears seldom occur.